**Which limit decides the final image size**

A square 1400x1400 photo sent through the Claude API to a model other than Claude 4.7 and later ends up at 1092x1092, far below the 1568 px edge limit. At that size it costs 39 × 39 = 1521 visual tokens (the unit of image cost), and one more pixel would push it to 1600, over the 1568 maximum. Tokens are the binding constraint for most photos and screenshots, so code should calculate the size instead of scaling to the longest permitted edge. The resize rule picks the largest aspect-preserving size within both limits.